**Acceptance test plan: Workload Identity Federation from Google Cloud to the Claude API**

Workload Identity Federation (WIF) lets a workload on Cloud Run, Cloud Functions, App Engine, Compute Engine or GKE with Workload Identity swap its Google identity token for a Claude API access token. Run these tests after the issuer, the Anthropic service account and the federation rule (the resource that matches token claims) have been created.

**Test 1: the identity token has the expected claims.** Execute from inside the workload:

```bash
curl -sS -H "Metadata-Flavor: Google" \
  "http://metadata.google.internal/computeMetadata/v1/instance/service-accounts/default/identity?audience=https://api.anthropic.com&format=full" \
 | jq -rR 'split(".")[1] | gsub("-";"+") | gsub("_";"/") | @base64d | fromjson'
```

The test passes when the decoded payload shows `iss` equal to `https://accounts.google.com`, `aud` equal to `https://api.anthropic.com`, and an `email` identical to the one in the rule.

**Test 2: the exchange succeeds.** Exchange the identity token at `POST /v1/oauth/token`. The test passes when the response contains an `access_token` whose first characters are `sk-ant-oat01-` and an `expires_in` value in seconds. Use a recently fetched Google token, since these expire after roughly 1 hour.

**Test 3: the Claude API accepts the credential.** Send a request authenticated with the access token from Test 2. The Google token is the input to the exchange, and the access token is the credential for Claude API calls.

**When Test 2 fails.** A `401` `authentication_error` whose message reads `Authentication failed` does not disclose its cause. Open the authentication history page in the Claude Console at `https://platform.claude.com/keys/workload-identity?tab=history`, copy the deny reason into the test report, and compare it with the claims printed in Test 1.